# Troubleshooting entry: no alerts from risk detection

**Applies to:** risk detection on a self-hosted Claude Managed Agents server, the feature in which Claude reviews agent sessions daily and reports risky actions.

**Symptom:** You turned on risk detection and expected an email, but your inbox is empty.

**Where to look:** Anthropic's risk detection troubleshooting guide addresses two problems that fit this symptom: a check that didn't run and an email that didn't arrive. Work out which of them you have before changing anything.

**If the email is what's missing:** Alerts depend on a mail server, which you connect to your server one time. Email notifies you when a daily check finds new high-risk sessions or pauses an agent. A session is high risk when the agent did something risky, found a way to do it, or attempted to. A session is medium risk when the agent tried something risky and was blocked, and those sessions deserve review as well.

**If the check itself never ran:** Some servers can't run risk detection at all, so look at the availability details for yours. The risk detection settings, results and limits reference describes when checks run and what they cover.

**If neither explains it:** A quiet inbox is not proof that agents behaved well. Claude Haiku 5.5, which performs the reviews, can miss risky behavior or flag a session by mistake, and checks skip very large sessions. Permission policies, credential vaults and the egress gateway are controls that you can use alongside risk detection.